**Q: Does the Microsoft 365 plugin for Claude just cover Outlook email?**

No, Outlook is one of four services it reaches. The Microsoft 365 plugin in the Claude Marketplace gives access to SharePoint, OneDrive, Outlook and Teams directly in Claude. All four come under the single Microsoft 365 listing. A plugin in the Claude Marketplace connects a team's apps, data and tools to Claude, and Microsoft 365 is among the ten "Most popular" plugins, which the marketplace describes as the ones teams reach for first.